**Q: Members keep asking for connectors. How do I see what's been requested and who asked, using the Claude API?**

Three `GET` calls in the Claude API's beta Organization endpoints cover this. A Connector Request is the organization's request record for one directory connector, identified by `directory_connector_id`.

```
GET /v1/organizations/connector_requests
GET /v1/organizations/connector_requests/{directory_connector_id}
GET /v1/organizations/connector_requests/{directory_connector_id}/requesters
```

Start with the first, which lists the organization's Connector Requests with the most recently requested first. The second retrieves the request for one directory connector. For the people behind a request, the `requesters` call lists the members who asked for that connector, newest first, with one entry per request.